**Claude for user feedback analysis**

The Claude app can take in a product team's customer feedback in one pass, including support conversations, NPS (Net Promoter Score) survey responses and notes from user interviews. Claude reads all of the material at once and picks out the themes and pain points that recur across hundreds of comments. It then synthesizes what it found into data workbooks, which turn qualitative comments into something a team can act on. Claude does the exhaustive reading and sorting, and the team keeps its time for improving the user experience.